AI Fluency for Students, a Claude Academy course, gives learners three things besides its 4Ds framework for thoughtful AI interactions. The first is an approach to AI-augmented learning that enhances rather than replaces their own talent, effort and education. The second is an approach to AI-augmented career thinking and job seeking that maintains authenticity while helping them communicate their unique experiences more effectively. The third is a personal AI policy that reflects their individual values.